A hotel front desk assistant saves conversations in a table with one column for text and another for function calls. When it rebuilds Claude's turn for the follow-up request, a block with an empty string has disappeared, because there was no column for it. That block is the `thinking` block, and during tool use with the Claude Messages API it is required in the next request even though its text is empty. In Anthropic's example on `claude-opus-5-6`, it looks like this:

```json
{ "type": "thinking", "thinking": "", "signature": "EosnCkYICxIMMb3L" }
```

The fix is to store the first response's `content` array whole and send it back as the `assistant` message, so that the `thinking` block with its `signature` sits alongside the `tool_use` block (Claude's call to the function). The `user` message with the `tool_result` comes after it.